The canva-creator skill in Anthropic's small-business plugin instructs Claude to export every Canva design after generation and before showing previews. Its reason is that the thumbnail in the autofill response, served at `design.canva.ai/...`, is a short-lived authenticated CDN URL. It expires within minutes, and a markdown image that embeds it then renders as a broken "Show Image" placeholder. The skill's reference describes the output of `POST /exports` as a permanent URL that is safe to embed in chat previews, attach to HubSpot posts and share with the owner.